**Order of events when Claude reports cost basis with the tres-cost-basis skill**

The tres-cost-basis skill in the TRES Finance plugin for Claude Code lays out the following sequence for showing per-asset cost basis results.

**First: split the rows.** When all pages of results have arrived, Claude separates assets whose `costBasis` is not null (Group 1) from assets whose `costBasis` is null while `calculatedBalance` != 0 (Group 2). Both groups are always shown.

**Second: check Group 2.** If it holds any non-trivial asset, meaning one that is not spam or virtual, the skill calls for the `financialIssue` query filtered to HIGH severity. The goal is to find `missing_fiat` issues, which flag sub-transactions without a fiat price, and to report them alongside the results. The filter value is written `"high"`, in lowercase, because the API uses DB-stored values. The query is not filtered by `type`, whose internal values may not match display names, so the `missing_fiat` entries are picked out after fetching.

**Third: look up prices.** Finding such issues starts the first half of a two-part fix. Claude is instructed to fetch historical prices automatically for each affected asset at its transaction timestamp. The TRES MCP pricing queries rely on a pricing engine that aggregates CoinGecko, CoinMarketCap, exchanges and other sources.

**Fourth: offer to apply them.** The prices are presented to the user with an offer to write them using a bulk fiat edit, the second half of the fix.

**Recommended alongside: a dashboard.** The skill suggests an HTML file with styled tables for both groups and a financial issues summary, saved to the outputs folder, with the link shared with the user. Fiat values use "$X.XXXM" at $1M or more, "$X.XXK" at $1K or more, and "$X.XX" otherwise.